**What happens to my prefilled assistant messages when I migrate Claude models?**

*We start the assistant turn ourselves to shape the format of the reply. Does the migration tooling touch that, or do I rewrite it by hand?*

That technique is called assistant-message prefill, and the tooling does look at it. `/claude-api migrate`, the subcommand of the `claude-api` skill in Claude Code that moves a codebase to a newer Claude model, includes prefill replacement. It converts prefill patterns to structured outputs, a Messages API feature, where that conversion is applicable. The skill explains each change and its reason as it edits, so you can see which prefills were converted.